A user on a Claude Team or Enterprise plan decides who can reach a new project at the moment of creating it. When only invited members should be able to view and use the project, the setting to choose is Private. When the entire organization should be able to view and use it, the setting is Public, provided public projects are enabled for that organization.